During code review at a fantasy-hockey league manager, someone flags a branch. When a returning sign-in doesn't name the expected issuer, the server bounces the browser back to Claude with an error. The reviewer asks whether that's the right destination.

It isn't. In connector sign-up with Claude, a beta service, your server sends a sign-in request to `auth.claude.com` and, on return, finds Claude's saved authorization request by your `state` and checks the callback's `iss`. These results call for a redirect to an error page on your own site, never to Claude's `redirect_uri`:

- `iss` is missing or wrong.
- The returned `state` matches neither a saved request from Claude nor a flow that your product started.

This differs from outcomes such as `error=access_denied` and `error=server_error`, which do go to the `redirect_uri` in Claude's request.